**We keep dozens of KMS keys in the account that will hold our EFS bucket. Can Anthropic's roles touch any of them, or call KMS directly?**

For the `ingest`, `read` and `maintenance` roles, neither. In the Terraform setup for an Enterprise Frontier Safeguards (EFS) S3 bucket on Claude Platform, their KMS grants name just the key that the file creates, and a `kms:ViaService` condition limits use to requests through S3. The `read` role's statement shows the pattern:

```hcl
{
  Sid       = "DecryptThroughS3"
  Effect    = "Allow"
  Action    = ["kms:Decrypt"]
  Resource  = aws_kms_key.retention.arn
  Condition = { StringEquals = { "kms:ViaService" = local.s3_via_service } }
},
```

Decrypting is all `read` gets. The `ingest` and `maintenance` roles each hold `kms:GenerateDataKey` along with `kms:Decrypt`.